**Q: New to Claude Managed Agents. What can an agent do out of the box, and how do I switch that on?**

Claude Managed Agents, Anthropic's hosted agent harness, ships a prebuilt toolset that you enable with one entry:

```json
{"type":"agent_toolset_20260401"}
```

That entry gives the agent eight tools: `bash`, `read`, `write`, `edit`, `glob`, `grep`, `web_fetch` and `web_search`. All eight are on by default, so no per-tool setup is needed to start using them.

Very large results get special handling. When a tool's output exceeds 100,000 characters, which is about 25k tokens, it automatically spills to a file in the session's sandbox, with a truncated preview standing in for the full text.